The sandbox network permission dialog in Claude Code asks whether to allow a connection to a host. Version 2.1.191 (June 24, 2026) improved it so that a host allowed with "Yes" was remembered for the rest of the session. Before that version, the dialog prompted again on every connection, even for a host the user had already allowed.